Priya is a student who has joined a robotics club and inherited a pile of Lua control scripts. She keeps losing track of where functions are defined, she is unsure what kind of value each one expects, and she finds her mistakes only when a script fails. She uses Claude Code and wonders what a Lua add-on would give her.

The Lua LSP plugin integrates the Lua Language Server with Claude Code. Its marketplace listing names these features among those it offers:

- go-to-definition
- code completion
- type checking
- diagnostics
- hover documentation

Go-to-definition addresses her trouble finding where a function is written. Type checking and hover documentation bear on what values a function takes, and diagnostics report problems in the code. Priya gets these features by installing Lua LSP.